Printing one line per successful request, with the request's label followed by its message's stop reason, is a compact way to review a finished Claude API Message Batch in PHP. Three properties supply what is needed: `$entry->result->type` filters for success, `$entry->customID` gives the label, and `$entry->result->message->stopReason` gives the stop reason. The entries themselves come from the Claude PHP SDK method `resultsStream()`.

```php
foreach ($client->messages->batches->resultsStream($batch->id) as $entry) {
    if ($entry->result->type === 'succeeded') {  // or 'errored', 'canceled', 'expired'
        echo $entry->customID, ': ', $entry->result->message->stopReason, "\n";
    }
}
```